# Worked example: a two-file skill served to Claude over MCP

An MCP server offers Claude a `pdf` skill through the MCP Skills extension. The skill's folder holds `SKILL.md` and `templates/form.md`.

**The file.** `SKILL.md` opens with YAML frontmatter and names the template by a plain relative path:

```markdown
---
name: pdf
description: Fill PDF forms & reports for R&D
---
Use the layout in templates/form.md.
```

The standalone `&` has a space after it, as required, while the one inside `R&D` needs none. The frontmatter has no YAML anchors and no `---` within a value. Text that YAML can retype would need quotes, as in `"yes"`, `"12:30"` or `"0755"`.

**The entry.** The server's `skills/list` result describes the skill with three members. The `uri` is `skill://pdf/SKILL.md`, the address of `SKILL.md`, which Claude compares as an exact string. The `frontmatter` object repeats the file's fields and values:

```json
{ "name": "pdf", "description": "Fill PDF forms & reports for R&D" }
```

Had the file contained `model`, `hooks` or `allowed-tools`, the object would keep them, although Claude ignores such fields.

The `resources` array has two items, one per file: `skill://pdf/SKILL.md` and `skill://pdf/templates/form.md`. Each gives its byte count in `size` and a `digest` made of `sha256:` and 64 lowercase hex digits. The server never sends `"dynamic"`.

**The effect.** Claude uses the template only if the entry lists it and the served bytes match. After an edit to the template, its `digest` and `size` have to describe the new bytes.